**Q: I've used plenty of AI chatbots. I assume Claude Cowork is the same idea, where I ask something, get an answer, and then build the slides myself?**

No, that pattern is the one Anthropic sets Claude Cowork against. Anthropic's Claude Cowork product guide calls most AI tools conversational: you ask a question in a chat window and get an answer back, but turning that answer into a deck, a doc, a spreadsheet or a sent email is still your job. The guide describes Claude Cowork as "built for the work, not just the answer." It is a version of Claude that reads and writes files on your computer, uses your connected work apps, and carries out multi-step tasks for you.